**Q: Can Claude Desktop on Windows use the `ssh.exe` from Git for Windows for SSH sessions?**

Yes, through the managed `sshClientPath` key, which was in beta when Claude Desktop v3.6556.1 (2026-10-22) made this change. On Windows, that release let the key accept Git for Windows' `ssh.exe`, or another OpenSSH 8.5 or newer under Program Files.

It matters who sets the key. The value is accepted where device management, or the bootstrap server that device management names, sets `sshClientPath` and also sets `sshTransport` to `system-openssh`. Deliver the two keys together from one of those places, and if you pick a different OpenSSH client, confirm that it is version 8.5 or newer.